Sellers on a handmade furniture marketplace get a drafted listing for each piece they upload. The prompt, written in the days of Claude Haiku 3.5, says only "Describe this item for buyers." After the upgrade to Claude Haiku 5.5, the drafts come back shorter and plainer than the team wants.

The prompt is what needs attention. Claude 4 and later models, including Claude Haiku 5.5, communicate in a more concise, direct style and need explicit direction. Prompts written for Claude Haiku 3.5 or Claude Haiku 3 should be reviewed as part of the migration.

The developer spells out what the old prompt left implied:

```json
{
  "model": "claude-haiku-5-5",
  "max_tokens": 16000,
  "messages": [{ "role": "user", "content": "Write a three-paragraph listing for this walnut side table. Cover materials, finish, and care in a warm tone." }]
}
```

Prompting also takes the place of `temperature`, `top_p`, and `top_k`, which requests to Claude Haiku 5.5 omit.